**Default effort if I never set it? C#, Claude API. I assumed `high` everywhere.**

There's no single default, because it depends on the model you call. `OutputConfig.Effort` in the Anthropic C# SDK is the setting that controls thinking depth on Claude Opus 5.6, Claude Sonnet 5.6 and Claude Opus 5.5, and on those three models it defaults to `medium`. Your assumption holds for Claude Opus 5, where the default is `high`.

In practice, two requests that both leave effort unset, one to Claude Opus 5 and one to Claude Sonnet 5.6, run at different effort levels: `high` and `medium` respectively. To compare those models at the same level, set `OutputConfig.Effort` explicitly on both requests.